A travel-planning chat starts each trip on one Claude model and hands harder itineraries to Claude Opus 5.6 midway. The developer plans to write a filter that removes the model's earlier reasoning from the transcript at every handover, fearing that unusable content would add to the bill.

The filter isn't needed. When a Messages API conversation changes models, whether to Claude Opus 5.6 or away from it, the application should keep sending the full history. Earlier reasoning travels in that history as thinking blocks. The API drops any thinking block that the receiving model can't read, and it doesn't bill for the dropped block.

So the travel app changes `model` to `claude-opus-5-6` and sends the same complete `messages` list. If it later moves the conversation to a different model, it again sends everything, and the API does the dropping.